**Which things involving thinking blocks make the Claude API return a 400?**

Four mistakes in how you send thinking blocks back produce a 400 error:

- Tampering with a run of consecutive thinking blocks, whether you edit them, change their order, or remove only some of them.
- Placing a thinking block inside a `user` message.
- Setting `cache_control` on a thinking block.
- Sending a request whose last item is a thinking block.

When you debug, compare the assistant message in your `messages` array with the `content` that Claude originally returned. That content should go back unchanged as one assistant message. If you have code that adds `cache_control` to blocks automatically, make it skip thinking blocks.